**Q:** How deep does srt look for files like `.bashrc` in subfolders on Linux, and can I change it?

**A:** Anthropic Sandbox Runtime (srt) uses `ripgrep` to scan subdirectories of allowed write paths for dangerous files, three levels deep by default. At that depth it finds a file down to `a/b/.bashrc`, and a dangerous directory or a repository's hooks and config one level higher (`a/.vscode`, `a/.claude/commands`, `a/.git/hooks`). The top-level setting `mandatoryDenySearchDepth` controls this, with default `3` and range `1` to `10`:

```json
{
  "mandatoryDenySearchDepth": 5,
  "filesystem": {
    "allowWrite": ["."]
  }
}
```

Higher values protect more but run slower. Files in the working directory (depth 0) are always protected, whatever the setting.